**Q: Since comments got blocked for our org, can I count on Security posture to stop me from overwriting an old one?**

Usually, but not always. When data-handling settings stop your organization from saving attestation comments, comments saved before those settings applied stay stored, and the Security posture page in claude.ai hides them. To protect a hidden comment, the page usually refuses to save when someone attests to that control again.

If the save is not refused, the new attestation can delete the hidden comment. Clearing the attestation deletes it outright. When you might need an old comment, contact your Anthropic account team before you attest again or clear.